**White lettering on a dark PowerPoint background**

For words placed over a dark or colored area of a slide, the Pitch Agent plugin's pitch-deck skill (anthropics/financial-services) sets the color to white at the level of the text run, `<a:r>`. The color goes in the run properties element `<a:rPr>`, which in the skill's example has `sz="1000"`, `b="1"` and `i="1"` among its attributes.

```xml
<a:rPr lang="en-US" sz="1000" b="1" i="1" dirty="0">
  <a:solidFill>
    <a:srgbClr val="FFFFFF"/>
  </a:solidFill>
</a:rPr>
```

What supplies the white is the nested `<a:solidFill>` holding `<a:srgbClr val="FFFFFF"/>`.